**Q: Can I hand-edit the protocol text that the clinical-trial-protocol-skill writes, and which files would I open?**

You can. Steps 2, 3 and 4 of the clinical-trial-protocol-skill (anthropics/life-sciences repository) save their output as markdown waypoints, which are human-readable protocol documents that users can edit directly. They live in the `waypoints/` directory:

- `02_protocol_foundation.md`: Step 2, sections 1-6
- `03_protocol_intervention.md`: Step 3, sections 7-8
- `04_protocol_operations.md`: Step 4, sections 9-12
- `02_protocol_draft.md`: Step 4, the concatenated complete protocol

Despite its `02` prefix, the draft file is listed under Step 4. The individual section files are preserved alongside the concatenated draft to make regeneration easier.